Lena writes the quarterly client letter for an advisory firm, and her drafts often come back from compliance covered in edits. She would like a second read before she hands the next one over.

The compliance workflow in Claude for Financial Advisors, Anthropic's plugin for advisory practices, does that job. Claude pre-checks client-facing drafts against the SEC Marketing Rule, flags what may need a closer look and what the firm's chief compliance officer (CCO) should see, and suggests rewording and disclosures. Lena gets two things back: a working file for the CCO and a clean redraft.

Anthropic sets a limit on what this step means: "It's a pre-check ahead of your review, not an approval." Lena's letter still goes through her firm's review, with the working file passed to the CCO.